The Changes section of the `PLAN.md` template in Anthropic's single-agent-loop-kit holds one block per change, copied from a model block and filled in as the change is made. Its heading gives the item number, the change, the variant and its branch or commit:

```markdown
### Item <n>: `<change>` (variant `<vN>`, branch or commit)
```

Each block opens with the table from `compare.py`, comparing the change with the last kept variant, and shows tokens used next to the estimate.